**Q: Two sessions, same Claude Managed Agents agent ID, clearly following different system prompts. How is that possible?**

They are running different versions of that agent. In Managed Agents (beta), an `agents.update()` call that changes the agent creates a new version under the same ID, so the ID alone doesn't identify a configuration.

Which version a session uses depends on when and how it was created:

- A session that already existed before the update keeps the version it started with.
- A new session that doesn't pin a version uses the new one.
- A session created by code that pins a version gets the pinned version until that code is changed.

To see your change in action, create a fresh session after the update, with no version pinned or with the new one pinned.